**Q: npm package name for the Claude TypeScript SDK?**

The package is `@anthropic-ai/sdk`, scoped under `@anthropic-ai`. Install it with:

```
npm install @anthropic-ai/sdk
```

This is Anthropic's TypeScript SDK for the Claude API. Your code imports it under that same name, as in `import Anthropic from "@anthropic-ai/sdk";`, and then sends requests with the `messages.create` function.

Installing the package is only part of the setup. You also need an API key from the Claude Console at platform.claude.com, and that key belongs in an environment file such as `.env.local` rather than in your source code, so that it stays out of version control.